**The `org-plugins/` directory in Claude Desktop on 3P**

The organization plugins directory, named `org-plugins/`, is a system-wide folder on each device. Claude Desktop on 3P loads an organization's plugins from it, and administrators distribute a plugin by copying it there. The directory is intended for devices that can't reach a git server or an HTTPS file host. It is the exception and not the usual route: for most deployments, Anthropic recommends a plugin marketplace instead.